Kenji's nightly job tries to match usage rows to his company's in-house plugins and finds no matches. The column he assumed held an identifier contains values like `serena@claude-plugins-official`.

He is reading `plugin_id` from the Claude API's beta Get Plugin Usage endpoint, `GET /v1/organizations/analytics/plugins`, which takes a key with the `read:analytics` scope. At present `plugin_id` has the same value as `qualified_plugin_name`, the plugin and marketplace name, and it can be null. The ID of the organization's own matching plugin is in `organization_plugin_id`, which is null without a match or a known ID and may cover other plugins with the same name.

A future API version will change this: `plugin_id` will return the plugin's ID, taking over the value now in `organization_plugin_id`. Kenji should join on `organization_plugin_id` today and read names from `qualified_plugin_name`.